**Choosing how far a Claude Code cloud session can reach**

A Claude Code cloud session can be open to any domain, held to an allowlist, or cut off from outbound traffic on its own network. The open setting is called **Full**, and the closed one is **None**. Between them is **Limited**, which combines the domains you enter with a default allowlist (package registries, GitHub, cloud SDKs) that counts only while the **Allow package managers** checkbox is checked. You pick one of the three per cloud environment, the configuration a session runs in, through the **Network access** field of the environment dialog.